**Q: I came across something called AutoRFP.ai in the Claude marketplace. What is it, and can I just add it and start using it?**

AutoRFP.ai's listing in the Claude marketplace describes it as AI RFP (request for proposal) software with source-grounded answers. What you add to Claude is its connector, which brings your live projects and your AI library into Claude. The projects it covers are of three kinds: RFPs, DDQs (due diligence questionnaires) and security questionnaires.

Adding the connector is not enough by itself, because there is one stated prerequisite: "Requires an AutoRFP.ai account." You need that account in order to use the connector with Claude.